**Q: What does a full authenticated MCP request look like on the wire for protocol 2026-07-28?**

Under Model Context Protocol version `2026-07-28`, it is an HTTP `POST` that carries the bearer token and the MCP headers, plus a JSON-RPC body. This one lists tools:

```http
POST /mcp HTTP/1.1
Host: your-server.com
Authorization: Bearer eyJhbGciOiJSUzI1NiIs...
Content-Type: application/json
Accept: application/json, text/event-stream
MCP-Protocol-Version: 2026-07-28
Mcp-Method: tools/list

{
  "jsonrpc": "2.0",
  "id": 1,
  "method": "tools/list",
  "params": {
    "_meta": {
      "io.modelcontextprotocol/protocolVersion": "2026-07-28",
      "io.modelcontextprotocol/clientInfo": {
        "name": "ExampleClient",
        "version": "1.0.0"
      },
      "io.modelcontextprotocol/clientCapabilities": {}
    }
  }
}
```

The `params._meta` object has three entries: the protocol version, the client info with a `name` and a `version`, and the client capabilities. The `Accept` header lists both `application/json` and `text/event-stream`. The access token travels in the `Authorization` header on every request and never in the URL.